**Quickest way to authenticate while I'm tinkering in the Simulator with Claude and Swift?**

Use `.apiKey` with a Developer API key scoped to one workspace, which you get from the Claude Console. In Claude for Foundation Models, the beta Swift package for Apple's Foundation Models framework (OS 27 betas, Xcode 27), it is one line:

```swift
ClaudeLanguageModel(name: .sonnet5, auth: .apiKey("YOUR_API_KEY"))
```

Keep this mode to development. Anyone can extract the key from a shipped app and make requests that are billed to your account. Before release, move to App Attest (`.appAttest`), where the device proves that the app is genuine and receives a short-lived token, or to a proxy on your own back end (`.proxied`). App Attest needs a physical device and doesn't work in the Simulator.